`GET /v1/files/{id}` is the Get Metadata endpoint of the Claude Platform Files API, which Claude Managed Agents uses for session resources and output files. It retrieves the metadata of the file identified by `{id}`. The SDK's beta method for it, in TypeScript-style naming, is:

```ts
client.beta.files.retrieveMetadata(id)
```

The path resembles the Download path, `/v1/files/{id}/content`, which fetches the file's contents instead.